Before deciding which prompt, tool description or API parameter to edit, a developer iterating on a Claude-powered app against an eval has an earlier question to answer: what should improve? A higher score is just one possible purpose. A cheaper request, a faster response or a working move to a different model each call for a loop that runs in its own way. The candidates come from whatever metrics and perf fields the eval really records. The answer is called the goal of the hill-climb, and it is always asked for, never assumed.